**Q: My old notes say an MCP server returns -32002 when a resource doesn't exist. Is that still the code, or did it get changed at some point?**

It was changed. `-32002` was what the Model Context Protocol (MCP) specification recommended before SEP-2164, "Standardize Resource Not Found Error Code", a Standards Track proposal created on 2026-01-28 that reached Final status. That proposal replaced it with `-32602`, JSON-RPC's Invalid Params code:

```json
{
  "jsonrpc": "2.0",
  "id": 2,
  "error": {
    "code": -32602,
    "message": "Resource not found",
    "data": {
      "uri": "file:///nonexistent.txt"
    }
  }
}
```

The text of SEP-2164 is a historical record of the accepted design and doesn't reflect later protocol changes, so check the current MCP specification and its changelog for authoritative requirements.